Three goals lead to three different Terraform actions for a Slack channel in Claude Tag (beta API, Claude Enterprise organizations only). Do you want Claude off there? Keep the channel's resource and change one setting:

```hcl
settings = {
  enabled = false
  # keep the channel's other settings here
}
```

Do you want the channel out of Terraform but still in Claude Tag? Write a `removed` block that sets `destroy = false`. Only when the channel itself should leave Claude Tag do you destroy the `anthropic_beta_claude_tag_slack_channel` resource, and that wipes its memory, sessions, settings, and other Claude Tag data with no recovery.